A product launch has wrapped up, and Colin plans to archive the shared Claude project his marketing team used for it. He assumes that shelving it will also clear out the people who helped only briefly.

Archiving doesn't do that. For shared Claude projects on Team or Enterprise plans, archiving a project does not reset its sharing permissions or remove members. All members, permission levels, and project knowledge are preserved, and everything is restored exactly as it was when the project is unarchived. That helps if Colin revives the project for the next launch, since he won't have to rebuild the member list.

To revoke someone's access, Colin has to remove that person in the project's sharing settings. He can do so either before or after archiving.